**File name rules in the Files API**

The Files API's file name rule has two parts. The name must be 1–255 characters long, and it must not contain any of these characters: `<`, `>`, `:`, `"`, `|`, `?`, `*`, `\`, `/`, or Unicode characters 0–31. A name that breaks either part returns a 400 invalid file name error. For example, `draft?.txt` fails on the question mark, and an empty name fails on length.